**Editing history right after a summary arrives (Anthropic TypeScript SDK)**

Once a beta tool runner yields its compaction summary (under the `compact-2026-09-04` beta), the message history is about to be overwritten, so attempts to change it in that loop iteration are errors. Appending with `pushMessages()` throws, as does supplying new `messages` to `setMessagesParams()`; non-message params remain editable. Asking for another compaction in that same iteration has no effect, so a check such as `usage.input_tokens > 100_000` won't cause a second one through `compactBeforeNextTurn()`.